Sixty project channels at an animation studio host visiting voice actors as Slack guests, and the producers want Claude to hold off answering whenever one is in the room. Looping over sixty channels seems excessive to the pipeline developer.

One workspace update does it. In the Claude Tag API, a beta for Claude Enterprise organizations, a workspace's setting applies in each channel that doesn't set its own. The developer takes the workspace's `slws_` ID, which List Slack Workspaces returns, and sets the guest policy, the setting for what Claude does while a guest is present. In Python, with an Enterprise Admin API key in `ANTHROPIC_API_KEY`:

```python
client = anthropic.Anthropic()

workspace = client.beta.organization.claude_tag.slack_workspaces.update(
    "slws_011CZkZnWa7xPc3uJfZe5LgT",
    settings={"guest_policy": {"type": "restrict"}},
)

print(workspace.settings.guest_policy)
```

With `restrict`, Claude doesn't answer while a guest is in a channel. The change can end Claude's running sessions in the channels that inherit the policy.